Standard Markdown habits don't carry over cleanly to Slack, because Slack has a separate markup syntax. Links are one example: Slack expects `<url|text>` rather than Markdown's `[text](url)`. Slack's syntax is called mrkdwn. For every Slack message Claude composes, the instruction is to write in mrkdwn without exception, according to `slack-messaging`, a skill of the partner-built Slack plugin in the anthropics/knowledge-work-plugins repository.